`02-breakouts/README.md` is the breakout index of Anthropic's agent-sdk-workshop repository, where breakouts are the agent scenarios that attendees run. The file contains a table called "Pick a breakout". When an author creates a new breakout, such as one in `02-breakouts/my-agent`, registering it in the index means editing this file and adding one row to that table.